On his laptop, Arjun runs a project's test suite and it passes, yet he never installed the solver that is supposed to check network policies. He suspects the tests skipped the important part.

He is working with the `openshell-policy` quickstart in Anthropic's claude-quickstarts repository, which proves that each NVIDIA OpenShell sandbox policy for Claude Managed Agents stays inside a signed ceiling. The tests in `tests/` use a stand-in prover, and they run `../openshell/on-work.sh` for real against a stub `openshell`.

One test uses the actual tool. `test_real_prover.py` puts the shipped base policy and the demo ceiling through the real `openshell-prover`, but only when that binary is on `PATH`, as it is in CI. On Arjun's laptop the real proof did not run; putting `openshell-prover` on his `PATH` makes it run there too.